Retrying gets you nowhere with an Amazon S3 bucket for one specific attach failure; read the object's `message` to learn why. A Google Cloud Storage bucket is different: act on the `message`, then send the request again. The failure comes from the Admin API when attaching customer-owned storage (External Storage, Enterprise Frontier Safeguards beta), and you recognize it as a `storage_verification_failed` error whose `failed_checks` contains one object with `check` set to `transcripts_support`.